Claude's Models API has two kinds of entry point. The Anthropic SDKs expose it as `client.models.retrieve`, which fetches one model, and `client.models.list`, which goes through all of them; Python and TypeScript use the same method names. Raw HTTP clients reach it under `https://api.anthropic.com/v1/models/`. Either route reports a model's ID (`id`), display name (`display_name`), token limits (`max_input_tokens` and `max_tokens`) and supported features (`capabilities`).

```python
one = client.models.retrieve("claude-opus-4-8")
every = [m.id for m in client.models.list()]
```